**A child span longer than its parent in a Managed Agents trace**

In a Claude Managed Agents trace, the `sessions.create` span can end well before the span nested beneath it. That is expected: the request returns once the turn begins, while the agent keeps working until the session goes idle. The longer child is `anthropic.session.turn` (`gen_ai.operation.name=invoke_agent`), one turn on one agent's thread. Turns begun through `initial_events` hang under `sessions.create`; turns begun by later messages or tool results hang under `sessions.events.send`. Why the turn ended is in `anthropic.session.turn.stop_reason`, which mirrors the idle event's `end_turn`, `requires_action` or `retries_exhausted`. This beta span reaches you through a telemetry destination, on the Claude API only.